A backend developer is adding a check to his team's Model Context Protocol (MCP) client so it confirms which authorization server sent each login response. Before writing it, he wants to see working code from the protocol's own SDKs.

The check he needs is defined in SEP-2468, a Final MCP proposal created 2026-03-25 that recommends the `iss` issuer parameter and requires clients to validate it against mix-up attacks. It names two reference implementations:

- MCP Go SDK: pull request #859 in `modelcontextprotocol/go-sdk`, at https://github.com/modelcontextprotocol/go-sdk/pull/859
- MCP TypeScript SDK: pull request #1957 in `modelcontextprotocol/typescript-sdk`, at https://github.com/modelcontextprotocol/typescript-sdk/pull/1957

Each one stores the expected issuer ahead of the redirect, compares whatever `iss` comes back, and refuses a response lacking `iss` only if the server advertises support. He can model his client on either, while checking the current MCP specification for anything changed since the SEP became Final.